**Can the Claude Messages API choose the caching spot for me, or must I mark a block myself?**

Either works, because prompt caching has two placement options. With explicit placement, you attach `cache_control` to the last block of the stable prefix, meaning the opening part of the prompt that stays the same between requests:

```json
"system": [
  {"type": "text", "text": "<large shared prompt...>", "cache_control": {"type": "ephemeral"}}
]
```

With automatic placement, `"cache_control"` goes at the top level of the request body, beside `model` and `messages`, and the API applies it to the last cacheable block. The difference is who picks the block: you in the first case, the API in the second. Whichever you use, confirm hits through `usage.cache_creation_input_tokens` and `usage.cache_read_input_tokens` in the response.